During code review at an airport shuttle company, a teammate notices that the new script fills `slack_channel_id` with a value pulled from the company's existing Slack bot config. That value is Slack's own channel ID, and it's the wrong one.

The script attaches a Bundle, a named set of access for Claude, through the Claude Tag API (beta, Claude Enterprise organizations only). The field takes the channel's Claude Tag ID, which starts with `slch_`. The corrected Python passes the Bundle's ID first, then the target:

```python
client = anthropic.Anthropic()

target = client.beta.organization.claude_tag.bundles.targets.create(
    "capp_011CZkZjLP1cWxj5EtMmdgbq",
    target={
        "type": "slack_channel",
        "slack_channel_id": "slch_011CZkZmRt4vNq8sHbYw2KdX",
    },
)
```

The reviewer checks one more thing. Once attached, the Bundle is usable by the channel's members through Claude. This Bundle can reassign drivers, so it counts as sensitive and belongs only on a private channel.